Choosing which Workspace a user joins is done through the URL when calling the Claude API's beta Create Workspace Member endpoint. The JSON body describes the user and the role, while the Workspace's ID is written into the path, as the shell variable does here:

```
https://api.anthropic.com/v1/organizations/workspaces/$WORKSPACE_ID/members
```

That position in the path is a string parameter, and its name is `workspace_id`.